Compliance and data-residency requirements sometimes dictate that an agent execute on infrastructure its owner controls. In Claude Managed Agents (beta), the answer is to configure the environment, which sets where sessions run, with a self-hosted sandbox in place of the Anthropic-managed cloud one. A different goal is operating the entire service yourself. For that, the offering is self-hosted Claude Managed Agents.